**Where does the data come from in the influencer dashboard Zapier built with Claude Cowork?**

Everything centers on a Zapier Table in which each influencer investment is one row, according to Matt Brown, Zapier's Senior Manager of Influencer Marketing. Three automated sources progressively enrich each row. A web scraper pulls current view counts, the Bitly API captures click-through data, and Zapier's Databricks warehouse supplies downstream conversion and product-upgrade metrics. To get that information onto the page, a Zap transforms the table into a JSON feed, and the dashboard's front end consumes the feed.